Puzzle designers at an escape-room company use an internal tool to test riddles. Some checks are a glance, and others require tracing a long chain of clues. The developer wants to compare Claude Fable and Claude Mythos models on this mix and has access to Claude Models on Google Cloud (Google managed) and Microsoft Foundry (hosted on Anthropic).

Adaptive thinking suits traffic like this: Claude weighs each input's complexity and reasons only as long as it judges useful, with no token budget to set. Through the Messages API, both platforms support it on three Fable models, Claude Fable 5.2, 5.1, and 5, and three Mythos models, Claude Mythos 5.2, 5.1, and 5. Each test request includes:

```json
{
  "thinking": {"type": "adaptive"}
}
```

The tool must handle responses with and without thinking blocks.